Claude follows an instruction in a bank's company-wide `#announcements` channel that nobody on the platform team remembers writing. An engineer traces it: the setting's source says `slack_workspace`, so she fetches that workspace by the source's ID and receives `404`.

The channel is shared across the bank's Slack Enterprise Grid, the structure that groups several workspaces under one company, and it is stored under the Grid's ID. In the Claude Tag API (beta, Claude Enterprise organizations only), such a channel inherits any settings that an owner stored on the Grid itself. The setting's source labels them as a `slack_workspace`, but Get Slack Workspace returns `404` for that source's ID.

The place to look for those settings is claude.ai. Her tracing script can treat this `404`, for a channel whose `slack.workspace_id` starts with `E`, as a cue to send the engineer there.